An AWS account, Google Cloud project, or Azure subscription may still refuse to verify or link in the Verification Portal after you have tried the fix for its message. For further help with such a linked cloud account problem on Claude Platform, there are two contacts to choose from: your Anthropic account team, or Anthropic support at https://support.claude.com/en/articles/9015913-how-to-get-support.